**I assumed coworkers would automatically find our Claude Console organization at signup. Isn't that on by default?**

No. The capability you're describing is called organization discovery, and an Admin must enable it before it's available. Until that happens, coworkers who sign up for the Claude Console with a business email address can't use discovery to find and join your organization.

Check the account type too. Organization discovery applies only to organization accounts on the Console and doesn't cover individual accounts. If yours is an organization account, an Admin can enable discovery from the Security page. One exception applies: organizations with single sign-on (SSO) enabled can't use the feature.